`OfMCPToolset` is the variant of `anthropic.BetaAgentNewParamsToolUnion` that gives a Claude Managed Agents agent the tools of an MCP server it has declared. In the Go SDK it points to an `anthropic.BetaManagedAgentsMCPToolsetParams`, whose `MCPServerName` repeats the `Name` used in the agent's `MCPServers` list. The entry belongs in the `Tools` slice passed to `client.Beta.Agents.New`.

```go
Tools: []anthropic.BetaAgentNewParamsToolUnion{
    {
        OfMCPToolset: &anthropic.BetaManagedAgentsMCPToolsetParams{
            MCPServerName: "github",
        },
    },
},
```